**File not found (404) in the Files API**

File not found is the 404 error that the Files API returns when the specified `file_id` doesn't exist or the caller doesn't have access to it. The body has a top-level `type` of `error`, an `error` object whose `type` is `not_found_error` and whose message names the file, and a `request_id`:

```json
{
  "type": "error",
  "error": {
    "type": "not_found_error",
    "message": "File `file_011CNha8iCJcU1wXNR6q4V8w` not found."
  },
  "request_id": "req_011CQFYcrRp7mCHLDsAYT8Qt"
}
```